The SciSpace listing in the Claude marketplace suggests three example prompts for the research paper search plugin. The first is "Find recent studies on intermittent fasting and cardiovascular health." The second, "Add columns for methods, population sample and findings," extends a table of results. The third is "Search papers on retrieval-augmented generation and summarize the top 5."